**Q: I picked the wrong region while setting up Claude Code for Bedrock. Can I fix it without starting over, and will I have to reselect my models from nothing?**

Run `/setup-bedrock` in Claude Code. After you've signed in, that command reopens the Amazon Bedrock wizard at any time so you can change your credentials, region, or model pins.

The wizard asks for your region, verifies which Claude models your account can invoke, and lets you pin them. On a repeat run, the model pin step starts from the models you currently have pinned, so you won't be choosing from a blank slate.